**Q: One eval run should be enough, shouldn't it? Same cases, same prompt, same Claude model.**

One run isn't enough to trust. A model can answer the same eval case differently from one run to the next, so Claude Academy's Introduction to Evals course advises running every setup two or more times before you rely on a score.

The course's August 2026 demo contains an example. Claude Haiku 4.5 failed three typical reports on the `schedule_status` field in the first run. After the prompt was revised, those three cases passed, even though no change touched that field's line. Results will differ on newer models, and each eval run has its own scores.